**Q: New to this. My sensor log export is enormous and I only want averages per device. Do I really have to put all the rows in the message to Claude?**

You don't. Combine two Claude Platform features: the Files API, which holds the file, and code execution, which gives Claude a sandbox to run code in. The file is mounted in the sandbox, Claude computes the averages there, and only the answer enters the context. That is the standard replacement for inlining large tables and artifacts.

It helps because your task has something to compute. When there is nothing to extract or calculate, skip it, as the sandbox round-trip only adds tokens. Container time also bills hourly once you pass a free allowance.